# Code Mode on a cloud provider: v2.1.331

Version v2.1.331 is the update target for people who reach Claude through a cloud provider, with no gateway in between, and are told that Claude Code's experimental Code Mode needs the Anthropic API. Code Mode has Claude write JavaScript that makes tool calls. The message appears as either `it only works with the Anthropic API` or `it only works directly with the Anthropic API`. Gateway users who see the same wording have a different remedy, namely the steps that belong to the reason `it isn't offered yet through a gateway or proxy`.